**Q: Primary Owner vs Owner in Claude – difference?**

The organization-wide data export is the difference. In a Claude Team or Enterprise organization, the Primary Owner can do everything an Owner can, such as changing organization settings, and can also run an export of data across the whole organization. An ordinary Owner doesn't have that export ability.

Each organization has exactly one Primary Owner, and it's usually the person who set up the account. If your nonprofit's operations lead created the Claude account, for example, that person is the likely holder of the role. You can see your own role under Organization settings > Members.